A 400 from an archive or delete request can occur in Claude Managed Agents even after the client polled correctly and saw that the session had stopped running. One cause to check is a workflow run that has not ended yet. In that state both `sessions.archive()` and `sessions.delete()` might be rejected, whatever the poll reported. Waiting out every run, or having the agent stop them, has to come first, because the `idle` status by itself is insufficient as long as a run stays open.